# API Error: 401 Invalid authentication credentials

```text
Please run /login · API Error: 401 Invalid authentication credentials
```

In Claude Code, this error means the API recognized the format of the credential but rejected the account or organization behind it. Anthropic returns it when a credential was recently revoked, when an organization was disabled or removed the user's access, or when the account itself was deactivated. An expired token isn't the cause. If `ANTHROPIC_BASE_URL` points at an LLM gateway, the text after `401` comes from the gateway instead.